Cowork session activity that happens while a member has Chat and Cowork unified on (Cowork's features inside claude.ai chat) has its own place in the List User Activity response on the Claude Enterprise plan, read with the `read:analytics` scope. The definitions mirror `cowork_metrics` name for name: `action_count` there matches `cowork_metrics.action_count`, for example. The object is `chat_cowork_unified_metrics.sessions`, typed `AnalyticsChatCoworkUnifiedSessionsMetrics`. Where the unified feature is unavailable, the response leaves out `chat_cowork_unified_metrics`.